**Q: What do I need in place before submitting a plugin to Anthropic's directory?**

Three things are required to submit from the developer portal on claude.ai. First, your plan and role must be ones that can submit to the directory. Second, the plugin must be in a repository on github.com, because that is where the directory reads plugins from. Third, your GitHub account must be connected on claude.ai.

Connect the GitHub account before you start the submission. The portal at claude.ai/directory/manage checks that the connected account can push to the repository holding the plugin, so read access isn't enough.